Routes under `/v1/memory_stores` make up the raw HTTP API for Claude Managed Agents memory stores, collections of text files that persist across sessions. The feature is in public beta under the `agent-memory-2026-07-22` header; also sending `managed-agents-2026-04-01` on a memory store request returns a 400. The CLI counterpart is `ant beta:memory-stores ...`. The routes include:

```
POST   /v1/memory_stores
POST   /v1/memory_stores/{memory_store_id}/archive
GET    /v1/memory_stores/{memory_store_id}/memories
POST   /v1/memory_stores/{memory_store_id}/memories/{memory_id}
GET    /v1/memory_stores/{memory_store_id}/memory_versions
```